**Q: What are the steps of the Description-Discernment loop? Once per project?**

There are four steps, and you run them for each task, not once for the whole project. The loop comes from the AI Fluency Framework, taught in Claude Academy's "AI Fluency: Framework Foundations" course:

1. **Describe** what you need clearly, covering the output (Product), the approach (Process) and how Claude should engage with you (Performance).
2. **Discern** the quality of what Claude returns.
3. **Refine** based on that discernment, through feedback, adjusted descriptions and further iterations.
4. **Integrate** your own expertise and judgment.

Continue the loop for every task in your plan until the project is complete. A project with five tasks takes you through these steps for all five.